Two AI projects land on a privacy counsel's desk in the same week: a sketch for a chatbot that nobody has built yet, and a recommendation engine already used across the whole business. She doubts they should get the same review.

Under the aia-generation skill in the AI Governance plugin of Anthropic's claude-for-legal repository, they don't, because deployment stage changes the AI impact assessment. A proposed system gets a design review asking whether it can be built safely. A pilot gets that design review plus a "before you scale" gate. A live system gets a retrospective check on whether it has caused harm and also a go-forward review. A live-and-scaled system gets all of these, plus a remediation plan if issues are found, because it can't just be turned off. Her chatbot gets the design review, and the engine gets the full set.